The `/v1/messages` endpoint used with the `code_execution` tool is where the data handling terms for programmatic tool calling apply. Programmatic tool calling is the Claude Platform feature that lets Claude call your tools from code in a code execution container. The terms are two: it is not eligible for zero data retention, and it is not eligible for HIPAA.